A parent organization, and the sibling organizations beneath it, don't inherit activity recording from a Claude Console organization that has Enterprise Frontier Safeguards (EFS, in beta on Claude Platform). Inside the EFS organization, though, there is no self-service way to switch the recording feature off. Both behaviors describe the Compliance API, which turns on when the EFS terms are accepted.